**Code review: beta header in a shared client**

*Reviewing a PR that adds `user-profiles-billing-2026-10-01` to every Claude API call in our shared client. The author says linked billing requires it everywhere, and that we can treat the integration as stable. True?*

Neither claim holds. On the Claude API, only requests that send `billing_policy` need the linked billing beta header `user-profiles-billing-2026-10-01`; other requests don't require it. As for stability, Claude Platform OAuth is a Beta Service: prerelease software provided under your agreement with Anthropic, such as the Commercial Terms of Service, and the Service Specific Terms. Its endpoints, parameters and behavior can change during the beta, and it might not be suitable for production use.